**Can a background session in Claude Code switch Auto-memory on?**

No, not since version 2.1.285. Claude Code changed the `/memory` command in that release so that Auto-memory can no longer be turned on from two kinds of session: a background session, and a session that one of Claude Code's own tools started. The restriction works in one direction only. Turning Auto-memory off from either kind of session still works, so to enable it you need a session that falls outside those two categories.